Marta builds desktop software for a chain of tutoring centers. Her Windows app needs to connect to Zoom's video library and hear back when a session's status changes, but the library is written in C++ and her window is written in C#.

The SDK wrappers guide in the partner-built Zoom plugin (`partner-built/zoom-plugin` in the `anthropics/knowledge-work-plugins` repository) bridges the two languages with a C++/CLI wrapper class, `ZoomSDKManager`. The class is a singleton, reached through its static `Instance` property. The guide's WPF example imports the wrapper namespace, then gets the instance and subscribes to its event in the `MainWindow` constructor:

```csharp
using ZoomVideoSDK.Wrapper;

public partial class MainWindow : Window
{
    private ZoomSDKManager _sdk;

    public MainWindow()
    {
        InitializeComponent();

        _sdk = ZoomSDKManager.Instance;
        _sdk.SessionStatusChanged += OnSessionStatusChanged;
    }
}
```

From then on, Marta's `OnSessionStatusChanged` method receives a status string and a message string from the wrapper.